Later stages of Sign in with Claude, a Claude Platform Beta Service, depend on values saved before the browser leaves for `auth.claude.com`. Checking the callback (Step 2) needs a stored value to compare against, which is `state`. Exchanging the code (Step 3) needs the Proof Key for Code Exchange (PKCE) code verifier. Validating the ID token (Step 4) needs the `nonce`. In Step 1 the back end generates the three at random, new for each sign-in, and keeps them with that user's browser session.